**Should `subject_prefix` in my Anthropic federation rule hold the `svac_...` service account ID? I'm wiring up an Okta service app and guessed that "subject" meant the Anthropic account.**

It holds an Okta value instead. In Claude API Workload Identity Federation, the rule's `match` block is compared with the claims in the JWT your workload presents. When an Okta service application obtains an access token with the `client_credentials` grant, Okta writes the application's Client ID into `sub`. Setting `subject_prefix` to that Client ID therefore identifies the workload:

```json
{
  "match": {
    "subject_prefix": "0oa1b2c3d4e5f6g7h8i9",
    "audience": "https://api.anthropic.com"
  },
  "target": { "type": "service_account", "service_account_id": "svac_..." }
}
```

As this excerpt of a rule shows, the `svac_...` ID has its own place under `target`. Okta generates the Client ID when you create the service app integration.